Rejected streaming and rejected web tools are two ways an `anthropic-messages` model gateway can fail model calls from self-hosted Claude Managed Agents after an upgrade from 0.16.0 or earlier. Each has its own fix. For streaming, the value `false` goes on `inference.gateway.streaming`. For web tools, remove all `web_tools` settings and expect two effects: an agent that names a web tool and keeps it on is refused by the server, while any other agent loses the tools without an error.